A security engineer wants to block homegrown scripts from using the company's model access. His draft rule is to accept a request only when its `User-Agent` header looks like Claude Code's and to reject everything else as an unapproved program.

That rule can't prove what he wants, including on Claude apps gateway, the self-hosted service between Claude Code and the model provider. A gateway sign-in token identifies the developer who approved the sign-in, not the program that uses the token. Claude Code signs in without a client ID or secret of its own, so a gateway has no way to verify which program is signing in. Any client can set `User-Agent` and other request fields.

Those fields are still useful for routing or metrics. He keeps `User-Agent` as a dashboard label and treats the token as evidence of which developer approved the sign-in.